**`node_modules` in marketplace plugins (Claude Desktop on 3P)**

The `node_modules` folder has to ship with a plugin whenever the plugin's hooks or MCP servers import npm packages. Claude Desktop on 3P doesn't run `npm install` for plugins that come from an organization's plugin marketplace. In a git-hosted marketplace, the folder is committed along with the plugin's other files. In an HTTPS-hosted marketplace, it goes inside the plugin's zip archive.